**Turning server-side checks off takes the Claude Desktop key**

An admin who wants Claude Code's built-in safety check, rather than the provider behind an LLM gateway, to review Auto mode actions in Claude Desktop might assume that an existing value of `0` in Claude Code's `CLAUDE_CODE_AUTO_MODE_SERVER` variable settles it. Claude Desktop's setting outranks that variable, so the variable shouldn't be relied on alone. The key to set to `false` is `inferenceGatewayAutoModeServerChecks`, shown in the app as **Server-side Auto mode checks**.